The Claude Partner Network was built by Anthropic for two purposes: to help any partner build a Claude practice, and to assist customers in finding qualified partners to bring Claude into their businesses. In announcing the network's reseller program, Anthropic said it has committed $100 million to support partner training, dedicated technical support and shared marketing.